**Which lines do I edit to run the C# example from the MCP authorization tutorial on a real host?**

The C# example server in the Model Context Protocol (MCP) authorization tutorial (protocol revision 2026-07-28) sets its network limits in these lines:

```csharp
string[] allowedOrigins = [serverOrigin];
var allowedHosts = "localhost;127.0.0.1;[::1]";
// ...
app.Run("http://localhost:3000");
```

Change the URL given to `app.Run` to the address to listen on, such as `http://0.0.0.0:3000`. Update `allowedOrigins`, whose entries include the scheme, and `allowedHosts`, whose entries have no scheme or port.

When a TLS-terminating proxy runs on the same machine, keep `app.Run` on localhost and change only the hosts and origins. The server URL must separately become the exact `https` URL that clients connect to.